**PanOS MCP: An Overview**

PanOS MCP is a plugin listed in the Claude marketplace on claude.com. Its purpose, in the words of its listing, is to "Control Palo Alto Networks PA-Series firewalls and Panorama with AI." Two Palo Alto Networks products are therefore in scope: the PA-Series line of firewalls and Panorama. The listing page carries an "Add to Claude" link.

The listing gives the size of the plugin as 117 tools across 16 modules. It names eight subject areas as examples of what those modules cover: security policies, NAT, objects, VPN, logs, WildFire, GlobalProtect and decryption. That enumeration closes with "and more," so the eight areas are a sample and not a complete inventory.

Two ways of working are called out as supported. One is staged commits, and the other is read-only inspection. The listing states support for both in a single sentence.

There is one condition under which the listing sends users elsewhere. Anyone with a multi-firewall setup is told to use the CLI mode, meaning the command-line mode, and is pointed to the GitHub repository at github.com/apius-tech/Palo-MCP. The repository's name, Palo-MCP, differs slightly from the marketplace name, PanOS MCP, and it sits under the apius-tech account on GitHub.